**Q: Policy-starter skill, claude-for-legal: where do tool sign-off and telling clients about AI use get handled?**

They fall under two different items in the checklist that the skill, part of Anthropic's ai-governance-legal plugin, offers for a draft AI usage policy. Tool sign-off belongs to Approval and review, item 3, which covers who approves a new tool, who approves a new use case, how the review request is filed, and what the SLA (service level agreement) is. Telling clients belongs to Disclosure, item 4. That item covers disclosure to clients (for firms), to courts, to counterparties, to employees, and to end users of an AI feature. The user decides whether to include either one before drafting begins.